**Getting an MCP server into Claude: with review or by URL**

Developers who want people to use their MCP server in Claude have two routes. On the first, Anthropic reviews the server and lists it in Anthropic's directory, and the result is called a directory connector. On the second, there is no Anthropic review: an individual user or an organization Owner types in the server's URL, and Claude treats it as a custom connector. Choosing one route does not rule out the other, so doing both is an option.